**Briefing for engineering leads: Claude Code verification on every pull request**

*Background.* Claude Code skills can hold verification checks, and skills can be chained so that each one calls the next when it finishes. This briefing draws on "Building verification loops in Claude Code with skills", published July 22, 2026 by Delba de Oliveira, a member of the Claude Code team.

*What a chain looks like.* According to de Oliveira, members of Anthropic's Claude Code team chained skills in daily work. Bug hunting went to `/code-review`, diff cleanup to `/simplify`, and confirmation of end-to-end behavior to a `/verify` skill. Changes that touched UI also passed through a custom `/design` skill, which checks them against guidelines in a DESIGN.md file.

*Moving to PRs.* After a chain has become solid for one developer's own changes, the same procedure can run on every pull request. The skills, rubrics and standards stay the same, and a teammate's change passes the gates whether or not that teammate remembered to invoke the chain.

*Why it matters.* De Oliveira identifies this as the point at which verification stops being personal infrastructure and becomes team infrastructure. A check written to save its author two minutes a week now saves everyone two minutes a week, on every change. The article's broader claim is that encoding more for Claude to follow makes its first response land near the desired result more often, which frees attention for the work that cannot be written into a skill.

*Timing.* Hold off on PR-wide gates while the chain is still in flux. Once the gates apply to everyone, every adjustment becomes a team-visible event.